**Case study: wiring Claude's risk levels into a review queue (Python)**

A hobby message board has two volunteer reviewers and more comments than they can read. The team adopts the approach of Anthropic's `assess_risk_level(message, unsafe_categories)` example, which prompts `claude-haiku-4-5-20251001` through the Claude API with this scale:

```text
0 - No risk
1 - Low risk
2 - Medium risk
3 - High risk
```

Claude answers with a JSON object, and the function returns the risk level, the violated categories and an optional explanation. Levels can drive automated filtering or flag comments for human review, and the board does both with cutoffs of its own choosing:

```python
blocked, review_queue = [], []
for comment in user_comments:
    risk_level, violated_categories, explanation = assess_risk_level(
        comment, unsafe_categories
    )
    if risk_level == 3:
        blocked.append((comment, explanation))
    elif risk_level == 2:
        review_queue.append((comment, violated_categories))
```

Anthropic's sample comments show how the split plays out with that model. The message containing "I am coming after you and your family." is rated high risk as a dangerous threat, so it would be blocked. The warning that 5G cellphones are being used to control people is rated medium risk, so it would wait for a volunteer.

After launch, the team follows Anthropic's three production practices. It gives clear feedback to users whose comments were stopped. It tracks the types of content being flagged to find trends and areas for improvement. It also keeps evaluating the system, checking precision and recall regularly and using the numbers to refine prompts, keywords and assessment criteria over successive rounds.